To let the TypeScript SDK execute a custom tool for a Claude Managed Agents (beta) session, you tell it which session to serve and which tools it has. If the agent declares `run_tests`, define a `betaZodTool` under that same name, store it as `runTests`, and list it in `tools`. Switching off the idle timeout is a matter of passing `maxIdleMs: 0`. The session ID and these options are the two arguments of the session tool runner: `client.beta.sessions.events.toolRunner(session.id, { tools: [runTests], maxIdleMs: 0 })`.